**Checking a device before SSH remote sessions in Claude Desktop**

An administrator preparing computers for Claude Desktop SSH remote sessions should confirm two things on every device. First, both `ssh` and `ssh-keygen` have to be present. Second, the version matters: a client older than 7.6 can't make the connection, and Windows machines call for a release newer than 7.6. These programs together are the OpenSSH client, which every such device needs.